**Two ways to use MCP with Claude: which one do I pick?**

*Hi all, still learning. I see a request parameter for Model Context Protocol (MCP) servers and also some helper functions in the Anthropic TypeScript SDK. They look like duplicates to me.*

They suit different setups. The Claude API's `mcp_servers` parameter lets Claude connect directly to remote MCP servers. Choose it when two things are true: the servers are accessible by URL, and tools are all that you need from them.

The SDK's MCP helpers (`mcpTools`, `mcpMessages`, `mcpResourceToContent` and `mcpResourceToFile`, from the beta path `@anthropic-ai/sdk/helpers/beta/mcp`) fit the other cases: a local MCP server, MCP prompts, MCP resources, or a need for more control over the connection. A hosted server that only offers tools points to `mcp_servers`. A server that runs on your own machine points to the helpers.